Nadia is the Primary Owner of her university press's Enterprise organization. She switched on Claude Data under **Templates**, and editors are making sales dashboards. Now the analytics lead reports that he can't mark a query as officially approved, and colleagues can't see results through his connection.

Those two abilities are beta features with their own settings. Certified queries are the official queries a data team has approved, which Claude can reuse. Live sharing lets people in the organization see a dashboard's results from the sharer's connections. On Enterprise plans both are off by default, while Team plans have both on by default.

Owners and Primary Owners on Team and Enterprise plans find these settings in **Organization settings > Artifacts**, under **Data**, apart from the Claude Data setting under **Templates**. Nadia notes that live sharing shows results to viewers who lack access to the source.